**Zocdoc plugin for Claude: search only, right? No tool for making the appointment?**

That's mistaken, because one of its tools is named `bookAppointment`. The Zocdoc plugin's page in the Claude marketplace lists three tools in total:

- `bookAppointment`
- `findCare`
- `searchProviderByName`

The page gives these tools by name only, with no parameters or individual descriptions. Its overall description of the plugin does cover booking as well as searching: users can find in-network doctors, see ratings from real patients and open appointments, and book instantly without leaving their chat with Claude.